Over 150 countries of operation and 37+ international brands spanning skincare, haircare, makeup and fragrance describe the company that a Claude Platform case study calls the largest cosmetics and beauty company in the world: L'Oréal. That case study covers the company's work on conversational analytics with Claude. It also notes that L'Oréal seeks a position as a leader in Beauty Tech by pairing its research and innovation with capabilities in AI, data and digital.